**New to the TypeScript Agent SDK here. The structured `/context` report has lots of fields. How are they organized, and whose model is `model` when subagents are running?**

The report's type, `SDKContextUsage` (exported since Agent SDK v0.3.232), falls into three groups:

- Whole session: `model`, `total_tokens`, `raw_max_tokens`, `percentage` and the optional `over_limit`.
- Breakdown: `categories`, an array with one `SDKContextUsageCategory` for each row of the usage-by-category view.
- Individual items: `mcp_tools`, `memory_files`, `agents` and the optional `skills`, which attribute tokens to specific tools, files, subagent definitions and skills.

As for `model`, it names the main loop's model, the one Claude Code computed the usage for. It doesn't refer to a subagent's model.